For weeks, a solo developer has worked with Claude Fable 5 on a tabletop game's rules engine. He has just given the agent a notes folder for lessons learned, but it is empty, and he dreads rereading old conversations to fill it by hand.

Claude Fable 5 can bootstrap this memory system, the notes it writes and later consults, from existing history. The prompt asks it to review past sessions and to use subagents, helper agents that take on delegated subtasks, to pull out themes and lessons:

```text
Reflect on the previous sessions we've had together. Use subagents to identify core themes and lessons, and store them in [X]. Make sure you know to reference [X] for future use.
```

He replaces `[X]` with his notes location in both places. The last sentence tells the model to come back to that location in later work.